**Q: I heard new installs of Claude's Microsoft 365 connector don't force a confirmation on every send. Can we just delete ours and add it back?**

Reinstalling won't help. Removing the Microsoft 365 connector and adding it again usually keeps your organization's original install date, and it doesn't remove the limit.

What you heard is true only for first-time installs. An organization that adds the connector for the first time after November 9, 2026 doesn't have the limit on the 11 Outlook, Calendar, and Teams write tools, which otherwise keeps users from choosing Always allow. HIPAA is the exception: for an organization that has enabled it, a first-time install doesn't end the limit. Other Team and Enterprise organizations that installed before November 9, 2026 will have the limit removed on or after December 9, 2026.